`mcpFileUploadsEnabled` ("Allow file uploads to managed MCP servers") is a boolean key of Claude Desktop on 3P (third-party deployments), available since 19.28495.0. It lets Claude send a session's files to managed MCP servers that accept uploads, and it covers the `http` entries of `managedMcpServers`. Files go only to the server's host, or to a host that `allowedEgressHosts` names with no wildcard. The risk is that servers can keep the files.